Phone and tablet browsers visiting claude.ai, push notifications to the Claude mobile apps, and Claude Duet voice calls all came under one organization-level control, according to a Claude changelog entry dated Dec 9, 2026. That control is the mobile access setting on Claude Team and Enterprise plans, the same setting that governs access to an organization from the Claude mobile apps.